A platform team lead has watched several agents dig into an incident, and she does not want the report-writing step to repeat that work or ignore how her team likes its write-ups done. Anthropic's "Ship Your First Managed Agent" workshop sample addresses both concerns in its `postmortem-report` skill, which tells an agent how to build the postmortem PDF.

In the workshop, an incident commander agent works with one investigator per page, meaning per on-call alert. The skill says the investigators' findings are stored here, and that the agent should start from them instead of investigating again:

```
/workspace/findings/*.json
```

The workshop also gives the agent memory stores, including one holding team history. The skill tells the agent to follow any postmortem conventions it finds in team memory.